One explicit sentence in a prompt can sharply lower the amount of false information Claude returns: a statement that it is acceptable to be unsure and to say so. For instance, a prompt asking for an analysis of a report can end by telling Claude to admit when it cannot assess something confidently. The drop in fabricated content can be drastic, although some hallucinations may remain. This basic strategy is called allowing Claude to say "I don't know."